A content block in a Claude response may be thinking or text, among its variants, and unwrapping it as the wrong kind throws in the Java SDK. Two patterns avoid that. Test before unwrapping, with `isThinking()` guarding `asThinking()`, or rely on the `Optional<T>` returned by `ContentBlock`'s `thinking()` and `text()` methods, which suits `.ifPresent(...)` and `.stream().flatMap(...)`.

```java
// Boolean check, then unwrap
if (block.isThinking()) {
    System.out.println(block.asThinking().thinking());
}

// Optional style
block.thinking().ifPresent(t -> System.out.println(t.thinking()));
```